**Q: A colleague told me "think harder" is the strongest phrase for making Claude Code reason longer. Is there nothing above it?**

There is one level above it: "ultrathink". According to Kashyap Coimbatore Murali's Claude Code ROI guide (anthropics/claude-code-monitoring-guide), whose sample telemetry shows Claude Code version 1.0.17 and models such as `claude-opus-4-20250514`, the word "ultrathink" triggers Claude's maximum thinking budget for complex analysis. The thinking budget is the number of tokens set aside for reasoning. The guide orders the phrases as "think" < "think hard" < "think harder" < "ultrathink", and each step up increases the tokens allotted to that reasoning budget. So "think harder" ranks third of four. For more detail, the guide points readers to Anthropic's Claude Code best practices doc.